**Lab exercise: measure how much of a thinking budget Claude Haiku 4.5 spends**

In this exercise you send one Messages API request with the Python SDK and compare two numbers. The request uses extended thinking, a deprecated mode for earlier Claude models in which you give Claude a token budget for reasoning before it answers. Claude 4.7 and later models return a 400 error for it.

```python
import anthropic

client = anthropic.Anthropic()

prompt = "Three pumps fill a tank in 4, 6 and 12 hours. How long do they take together?"

response = client.messages.create(
    model="claude-haiku-4-5",
    max_tokens=16000,
    thinking={"type": "enabled", "budget_tokens": 10000},
    messages=[{"role": "user", "content": prompt}],
)

for block in response.content:
    match block.type:
        case "thinking":
            print(f"Thinking: {block.thinking}\n")
        case "text":
            print(f"Answer: {block.text}")

print(response.usage.output_tokens_details.thinking_tokens)
```

**Step 1. Check the parameters.** A valid `budget_tokens` is 1,024 or more and smaller than `max_tokens`, which leaves space for the answer. The value 10,000 passes both tests against 16,000.

**Step 2. Read the blocks.** The loop inspects `block.type`. A `"thinking"` block holds its content in `block.thinking`, and a `"text"` block holds the answer in `block.text`.

**Step 3. Compare use with budget.** The last line prints `usage.output_tokens_details.thinking_tokens`, the number of tokens that Claude spent on thinking.

**Interpreting the result.** A figure far below 10,000 is not a fault. Claude Haiku 4.5 treats the budget as a target and can finish thinking well before reaching it. The budget is not a ceiling either. If you need a firm bound on output, lower `max_tokens`, the only hard limit in this request, and keep it above the budget.